One person's name is routinely written differently in a payment processor and in a ledger, whereas an email address is a stable key. Recent payments are therefore matched by email when the ledger and the processor or storefront both expose it, and a fallback match on name is labeled "name match only — verify" in the table. Airwallex needs a single list call and no date window: if `payment_status` shows `PAID` but the balance remains in the ledger, the flag is "possibly paid — verify." These matching rules come from the invoice-chase skill in Anthropic's Small Business plugin.